**`create()` or `create_stream()`: how do I pick?**

*Autocomplete on `client.messages()` in the Anthropic Rust SDK offers both. I figured streaming was purely cosmetic, a typing effect for chat UIs.*

It does more than that. `create()` hands you the finished message. `create_stream()` returns events as they arrive, which is what lets a UI show text early.

The second reason to stream has nothing to do with display. When a reply has a large `max_tokens` value, the SDK returns an error if that reply isn't streamed, so long outputs belong on `create_stream()` even when nothing is shown to a user.

```rust
// Finished message
let message = client.messages().create(params).await?;

// Events as they arrive
let mut stream = client.messages().create_stream(params).accumulate().await?;
```

The Rust SDK is in beta, and minor releases before version 1.0 can include breaking changes.